A secondhand furniture marketplace already sends uploaded PDF assembly manuals to Claude. Now its Ruby developer wants Claude to write listing descriptions from sellers' photos and asks how much of the existing request code has to change for a picture.

Only one value in the content block changes. With the Claude Files API, which stores uploads and lets messages refer to them by ID, a PDF is referenced by a block of type `"document"`. An image uses `"image"` instead and keeps the same source. In the Anthropic Ruby SDK (1.64.0 or later, no beta header), with `file` being the object that `client.files.upload` returned for the photo:

```ruby
{ type: "image", source: { type: "file", file_id: file.id } }
```

The developer places this block in the user message's `content` array, next to a text block asking for the description.